**MCP Roots: client security requirements**

Roots, deprecated as of Model Context Protocol (MCP) version `2026-07-28`, lets clients expose filesystem directories and files to servers, and it places four MUST-level security duties on those clients. A client MUST expose only roots that have appropriate permissions. It MUST validate every root URI to prevent path traversal. It MUST implement proper access controls, and it MUST monitor whether roots remain accessible.